Files moving through Zoom Meeting SDK chat produce three kinds of notification. The start of a send is reported by `onFileSendStart(ISDKFileSender* sender)`, a received file by `onFileReceived(ISDKFileReceiver* receiver)`, and transfer progress by `onFileTransferProgress(SDKFileTransferInfo* info)`. Each is a callback of the `IMeetingChatCtrlEvent` interface. In the Zoom plugin's Windows example, the handler for a received file prints one line:

```cpp
void MeetingChatEventListener::onFileReceived(ISDKFileReceiver* receiver) {
    std::cout << "File received" << std::endl;
}
```